# Comparing Hook Behavior in Claude Code 2.1.323

Hooks are handlers that run at named points in Claude Code, and they come from users, plugins and mods. Version 2.1.323 changed how much effect several kinds have.

| Hook | Situation | Result in 2.1.323 |
|---|---|---|
| `PreToolUse` | It returned "allow", then the tool's permission check failed with an error | The call is decided as if no hook had answered |
| `PermissionRequest` | It rewrote the input, and the permission check failed on that input | Claude Code asks again, or refuses where nobody can answer |
| `engine.create` in a mod | Hooked by `*`, by namespace or by negation | The hook only observes |
| `engine.create` in a mod | Hooked by name | The hook can add or withhold a `$` noun |
| `tool.list` in a plugin | It adds or removes tools | The change applies to the model and every agent |

The two permission rows handle a failed check differently. With `PreToolUse`, the hook's "allow" is set aside. With `PermissionRequest`, the question goes back to a person if one is available.

For mods, the way the hook is written also affects validation. `claude plugin validate` fails a mod whose `engine.create` hook departs from the one accepted form, though installed mods continue to load.

A further change concerns who may switch hooks off. In two settings, a repository's own settings can no longer disable the user's hooks or turn plugins on or off. Those settings are self-hosted runners under `--trust-workspace false` and VS Code sessions opened in an untrusted folder.